**From first run to filed record: four Claude for Financial Advisors skills in sequence**

Claude for Financial Advisors is Anthropic's plugin of advisor workflows, called skills, for Claude Cowork. Four of them can be arranged along the course of a client relationship.

**First run: `/onboarding`.** This guided setup learns the advisor's firm, priorities and tech stack. It then connects the advisor's tools and runs a sample demo.

**A prospect arrives: `/prospect-intake`.** The prospect's statements are normalized into three outputs: a summary, an analyst handoff and a what-to-expect memo.

**Ahead of a client review: `/pre-meeting`.** The skill builds a prep document with seven parts: a snapshot, relationship signals, open items, a portfolio review, planning topics, an agenda and talking points.

**Once the meeting is over: `/post-meeting`.** A meeting artifact or transcript goes in. From it the skill produces a note for the CRM (customer relationship management system), plus the action items and opportunities it heard. Where a research piece is named, its link is included.

**Approval and filing.** `/post-meeting` shows all of these items in one batch for the advisor to approve, writes what was approved, and offers to file the record. This step follows a rule that covers the whole plugin: the advisor must explicitly approve any action that writes back to an external system, CRM updates and client drafts among them, and each write to a client system pauses for that approval.